Every Friday, a developer at an e-bike maker asks colleagues to paste their best Claude Code debugging conversations into a document for the engineering newsletter. The pastes arrive incomplete, often without the commands Claude ran.

Because the company is a Claude Enterprise organization, the Compliance API can supply the conversation. For a local session, one that runs on a user's machine, `GET /v1/compliance/apps/sessions/local/{session_id}/messages` returns a transcript reconstructed from the captured Claude API calls. It contains user prompts, assistant text, tool calls, and the text portions of tool results, returned as they were sent apart from size truncation. The call needs a Compliance Access Key with the `read:compliance_user_data` scope.

The developer shouldn't pipe this straight into the newsletter. Nothing masks URLs, credentials, or personal data in the content, so a token printed by a tool appears as it was sent. Transcripts must be treated as sensitive.